**Q: I'm new to Zoom's API and just want to see which clips exist, then open one of them. What do I call?**

Two GET operations in the Zoom Clips API cover that:

```http
GET /clips
GET /clips/{clipId}
```

`GET /clips` lists all clips, and its operation ID, the name that identifies the operation in Zoom's OpenAPI document, is `GetUserClips`. `GET /clips/{clipId}` gets a single clip, with `{clipId}` replaced by the ID of the clip you want, and its operation ID is `GetClipById`. The Clips reference in the partner-built Zoom plugin for Claude files both under the Clips tag. That reference also advises checking the Zoom API Hub operation page for each call's exact scopes before implementing it.